Before working out how an organization is charged for Claude, an administrator needs two answers: whether the plan is self-serve or sales-assisted, and whether its seats are the current single Enterprise seat or one of the legacy types. Together these determine which Claude Enterprise billing rules apply. The colleague who created the Enterprise account, or the organization's Anthropic account manager, can confirm the plan type.